To list new designs on a print-on-demand T-shirt marketplace, an agent must pick a size from a dropdown and attach an artwork file. The developer's handler reads `x` and `y` from every target and breaks on those two steps.

The browser use tool (`browser_toolset_20260801`, Messages API) has a second target shape, `RefTarget`, which names an element:

```json
{ "type": "ref", "ref": "ref_2" }
```

The value in `ref` is an element reference that `read_page` or `find` returned. Nine members accept this shape. Six of them also accept coordinates: `left_click`, `right_click`, `middle_click`, `double_click`, `triple_click` and `hover`. The other three, `scroll_to`, `form_input` and `file_upload`, have no coordinate target at all, so their handlers look up the referenced node.

`file_upload` is best left disabled unless the task needs it, as this one does.